**Where Claude answers after someone responds to its post elsewhere**

A colleague replies under a message that Claude posted in another Slack channel for you. If you made the request in a channel, Claude reads the reply and its response shows up back where you asked, leaving the other thread alone. Delivery stops for as long as your conversation has guests or is shared with another organization. If you asked in a one-to-one DM, the reply never arrives there, and you continue by writing in the DM yourself. This is Claude Tag's reply handling for cross-channel posts.